**Client requirements: a link-summarizing app on self-hosted Claude Managed Agents**

The app lets a user paste a link, and an agent reads the page with the `web_fetch` tool. The following requirements cover how the app handles refusals from the server's web tools.

**R1. Put the link in the conversation.** `web_fetch` accepts URLs only from certain sources and otherwise fails with `url_not_in_prior_context`. The client therefore sends the pasted URL in a user message.

**R2. Handle links that lead elsewhere.** A fetch can still fail when the page redirects to another site. In that case the app asks for the final URL and sends that one.

**R3. Show the whole `400` message to the administrator.** While the agent conflicts with the server's `web_tools` settings, two operations return `400`: saving the agent and starting a session with it. The end of the message shows the cause, so the app must not cut it short.

**R4. Map the cause to an action.**
- An ending such as `web_search is turned off` means web tools are off on the server. Either an operator turns them on, or the agent's entry for that tool gets `"enabled": false`. This app depends on `web_fetch`, so if that tool is the one turned off, the server setting has to change.
- A named domain that isn't allowed, or a named maximum content size, means the agent goes past the server's limits on what agents can read. The agent is updated to stay inside those limits.

**R5. Don't retry these `400` errors automatically.** They persist until the agent and the settings agree.